**`scope` values in Linked billing**

`scope` in a Linked billing authorization request (Claude Platform OAuth, beta) is `billing:attribution`. The longer form also returns a refresh token and works only with **Offline access** turned on for your app:

```python
"scope": "billing:attribution offline_access",
```

How your back end bills determines whether you need the refresh token. For a customer who is already linked, adding `offline_access` creates a new connection (the link between their Claude organization and your user profile) that replaces the earlier one.